**html-plan: the `<script type="text/plain">` child of a block**

In the html-plan plugin, found in the anthropics/claude-plugins-community repository, a plan is an HTML page assembled from blocks such as `doc-machine`. Every block keeps its source text in a `<script type="text/plain">…</script>` element, which must be the block's first child. Inside that element `<`, `>` and generics are safe to write. If the wrapper is missing, the first stray `<` cuts the block short, and pack, the step that bundles the page into a single file, reports an error.

```html
<doc-machine name="msg" caption="Dashed green is proposed.">
<script type="text/plain">
machine msg initial scheduled
state scheduled   # Saved. Waiting for its time.
state sent      final   # Moved to Sent.
scheduled -due-> sent : at send_at
</script>
</doc-machine>
```